**Q: Ballpark, how many tokens does a fetched page cost with the Claude API's web fetch tool? I'm guessing a PDF paper is about the same as a blog post.**

A research paper can be far larger. Web fetch retrieves the full content of webpages and PDFs, and typical token usage looks like this:

| Content | Size | Approximate tokens |
| --- | --- | --- |
| Average webpage | 10 kB | 2,500 |
| Large documentation page | 100 kB | 25,000 |
| Research paper PDF | 500 kB | 125,000 |

By these estimates, the 500 kB paper uses about 50 times the tokens of the 10 kB webpage. The tool carries no extra charge, so these tokens, billed at standard rates once they enter the conversation context, are the cost. To limit them, set `max_content_tokens` on the tool.